Nothing changed between Monday and Tuesday, yet a car-wash membership bot passed several fewer of its roughly 60 test chats. The developer is searching the commit log for a bug.

Run-to-run noise may explain it. Anthropic saw this while running the Claude API skill's `hillclimb` configuration search on tau2-bench retail on September 6, 2026. On 57 held-out tasks, three identical runs of Claude Sonnet 5 at default effort, caching on, passed between 42 and 47, a spread of 5 tasks with no change at all.

Noise also flatters candidates. In that same search, a prompt edit aimed at accuracy scored 79.8% on two runs against a 79.5% start, then 73.7% on three fresh runs, and was reverted. The developer should repeat the unchanged configuration several times to learn its spread, and confirm any apparent improvement on fresh runs, as `hillclimb` does with its winner.